A tutoring site still runs on a Claude model that predates Opus 4.6 and Sonnet 4.6, and its developer wants the model to work through algebra problems before replying. On these older models, extended thinking in the Claude Messages API is switched on with `"type": "enabled"` plus `budget_tokens`, a token budget for the thinking. The number has two limits: it must be at least 1024, and it must be smaller than the request's `max_tokens`. A budget of 500 is too small, and a budget of 16000 alongside `max_tokens` of 16000 fails the second rule. The fields below satisfy both:

```json
"max_tokens": 16000,
"thinking": {"type": "enabled", "budget_tokens": 8000}
```

If the site later moves to Opus 4.6 or later, or Sonnet 4.6 or later, adaptive thinking (`{"type": "adaptive"}`) is the form to use.